**`read_write` memory stores and prompt injection**

`read_write` is the access mode a memory store gets by default when attached to a Claude Managed Agents session. Memory stores, in beta, hold text documents that persist across sessions. The default carries a risk for any agent that processes untrusted input: user-supplied prompts, fetched web content, or third-party tool output. A successful prompt injection in that input could make the agent write malicious content into the store. Later sessions then read the content as trusted memory.